**Q: Is server-side fallback a Fable-only thing? Every example I've seen uses `claude-fable-5`.**

Fable is one of four supported families. Server-side fallback, which has the API retry a refused request on another model and return one response, supports ten models:

- **Fable:** `claude-fable-5-2`, `claude-fable-5-1`, `claude-fable-5`
- **Mythos:** `claude-mythos-5-2`, `claude-mythos-5-1`
- **Opus:** `claude-opus-5-6`, `claude-opus-5-5`, `claude-opus-5`
- **Sonnet:** `claude-sonnet-5-6`, `claude-sonnet-5-5`

Match the exact ID, since support is listed per version. The feature is in beta, uses the `server-side-fallback-2026-07-01` header, and is offered on the Claude API and on Claude Models on Google Cloud (Anthropic managed).